**Q: Is there a way to ask an MCP server which protocol versions it speaks before I send it real work?**

Yes, call `server/discover`. Model Context Protocol (MCP) specification revision 2026-07-28 added this RPC (SEP-2575), and through it a server advertises three things: the protocol versions it supports, its capabilities and its identity. The obligations differ by side. Servers MUST implement `server/discover`, while calling it is optional for clients. A client MAY call it ahead of any other request to select a version up front, which is your case. On the STDIO transport, a client MAY also use it as a backward-compatibility probe.